If you switch off your key at 2:00 p.m., a Claude request in flight at 2:20 p.m. might still go through. By about 3:00 p.m., Anthropic can no longer decrypt the data protected by that key, and requests fail. The gap is expected with customer-managed encryption keys (CMEK): disabling the key, or removing Anthropic's access to it, can take up to 1 hour to apply.